**From prompt string to parsed verdict with the Claude Python SDK**

Turning a finished moderation prompt into a usable Python object takes two steps: send it, then pull the JSON out of the reply. The reply's `content` is a sequence of blocks, so the code selects the first text block before decoding.

```python
response = client.messages.create(
    model="claude-haiku-4-5-20251001",  # Using the Haiku model for lower costs
    max_tokens=200,
    messages=[{"role": "user", "content": assessment_prompt}],
)
text_block = next(block for block in response.content if block.type == "text")
assessment = json.loads(text_block.text)
```

In this snippet, `client` is an SDK client created earlier and `assessment_prompt` holds the prompt text. The 200-token limit and the lower-cost Haiku model are the settings used in Anthropic's `moderate_message_with_definitions` example for the Claude API.